One warehouse is nearly out of headlamps while another has plenty. A logistics coordinator studying a sample inventory agent wants to know when it should move existing stock instead of buying more.

The reorder-policy skill in Anthropic's StockPilot workshop (Code with Claude 2026) covers the case where one warehouse is low and another has surplus. It tells Claude to transfer when three conditions hold together. The surplus warehouse must have more than 30 days of cover for itself, meaning its stock would last that long at its rate of sale. The transfer, which takes 3–5 days, must beat the best supplier lead time. And the quantity needed must be about 200 units or fewer (written ≲200). WH-CENTRAL is the default source warehouse. A need for 120 headlamps, with ample cover at WH-CENTRAL and a best supplier lead time of 7 days, would meet all three.